**Q: My understanding is that LG CNS Build Factory is a delivered service with Claude Code underneath. Do I have that right?**

Yes. LG CNS Build Factory is a turn-key software development service from LG CNS, the IT services arm of LG Group. It modernizes decades-old enterprise systems at production scale, and Claude Code is its engine. Anthropic's case study describes Build Factory as the company's newest offering.

Keep it distinct from the similarly named Build Center, which is LG CNS's technology delivery organization of 200 engineers. Build Factory is the service offered to customers, while the Build Center is the engineering group. LG CNS adopted Claude Code as the standard development approach across the Build Center.